No single beta covers every context-management edit that a Go program can send to the Claude API. A request that clears thinking uses `BetaClearThinking20251015EditParam`, and one that clears old tool results uses `BetaClearToolUses20250919EditParam`. In the Anthropic Go SDK, both of these depend on the following line:

```go
Betas: []anthropic.AnthropicBeta{"context-management-2025-06-27"},
```

Putting `compact-2026-01-12` there would be a mistake for either of them. That name belongs to a different beta, compaction, whose edit type is `BetaCompact20260112EditParam`.